**Requesting high-effort adaptive thinking from Claude Opus 5.6 over raw HTTP**

To ask Claude Opus 5.6 for adaptive thinking at high effort without an SDK, send JSON to `https://api.anthropic.com/v1/messages` with three headers: `Content-Type: application/json`, `x-api-key` holding the API key, and `anthropic-version: 2026-10-21`. The depth level is named `effort` and nests under `output_config`. The `"summarized"` value goes to `display`, a member of the `thinking` object.

```json
{
  "model": "claude-opus-5-6",
  "max_tokens": 16000,
  "thinking": {"type": "adaptive", "display": "summarized"},
  "output_config": {"effort": "high"},
  "messages": [{"role": "user", "content": "What is 27 * 453?"}]
}
```